**Claude Approvals policy file: size limits**

`.claude/approvals.yml`, the Claude Approvals policy file, says who has to approve a pull request and when Claude may approve it. Approvals refuses a file that exceeds any of these limits:

| What | Limit |
| :- | :- |
| One policy file | 448 KiB |
| Rules in a file | 512 |
| Locals in a file | 512 |
| Patterns in a rule, not counting `"!"` items | 256 |
| Overrides | 16 in a rule, 128 in a file |
| Entries in any list | 1,024 |
| `purpose` | 1,000 characters |
| A condition | 4,096 characters, eight levels of parentheses |